**We run Claude on Microsoft Foundry. I assumed redefining a tool mid-conversation only works on Anthropic's own API. Is that right?**

No, Foundry is covered. Redefining a tool by value means sending a `tool_addition` block whose `tool` is `{"type": "tool_definition", "definition": {...}}`, under the beta header `inline-tools-2026-09-15`. That works on four platforms:

- the Claude API
- Claude Platform on AWS
- Claude Models on Google Cloud (Anthropic managed)
- Microsoft Foundry

Bedrock Mantle and Vertex are different. Their only header for mid-conversation tool changes is `mid-conversation-tool-changes-2026-07-01`, which works by reference: it adds or removes tools by name and carries no new definition. You also need a supporting model, for example Claude Opus 5.6 or Claude Sonnet 5.6; Claude Sonnet 5 is excluded.